**Three rounds with `doctor` on a Docker Compose host**

Consider a hypothetical Claude Enterprise MCP tunnel on Docker Compose whose tunnel client has never connected. The host's outbound traffic passes through a forward proxy that intercepts TLS. All commands run in the install's deployment directory.

*Round zero.* The `tunnel-client` container isn't running, so `doctor` isn't the step yet. The operator runs `docker compose logs tunnel-client`, finds the error in the list of tunnel client errors, and applies its fix. (The Helm equivalent: a pod whose status isn't `Running` is treated as a rollout that doesn't finish.) With the container up, the diagnostic command can run:

```bash
docker compose exec tunnel-client /tunnel-client doctor --config /etc/tunnel-client/config.yaml
```

*Round one: TCP fails.* A failure in DNS or TCP calls for comparing the firewall rules with the outbound connections that the tunnel stack makes. One rule is missing, and the operator has it added.

*Round two: TLS fails.* Here the network layout decides the fix. Since a forward proxy intercepts TLS on this host, the operator uses the fix for `certificate signed by unknown authority`. On a host with no such proxy, the firewall would be the thing to check.

*Round three: `local proxy` fails.* This check concerns the tunnel stack's own proxy. The operator takes the error from the proxy's logs to the list of proxy errors, and also opens `config/tunnel-client.yaml`, where `proxy.url` has been mistyped. On Docker Compose the value should be `http://mcp-proxy:8080`.

Had the `doctor` output or the tunnel client's log contained an error message at any stage, the operator would have looked it up among the tunnel client errors. On a research preview tunnel, these steps require release 3.0.0 or later.